Two engineers at a ticketing platform disagree over which model should drive their test-repair agent. One wants Claude Fable 5.2 turned down a notch, and the other wants Claude Opus 5.5 left as it ships. Both options run at `medium` effort, effort being the Claude Platform setting that trades cost for intelligence. For Claude Opus 5.5, `medium` is the default; Claude Fable 5.2 defaults to `high` on the Messages API.

Anthropic's internal agentic-coding benchmark compared the two on repository tasks. Claude Opus 5.5 at `medium` cost under two thirds as much per attempt as Claude Fable 5.2 at `medium`. The Claude Fable 5.2 number comes from a single run, while Claude Opus 5.5 had five attempts per task. The engineers can take that ratio as a starting estimate and then compare cost per completed task on their own failing tests.